**Rendering what a remote tool sent back**

An interface that displays the output of Model Context Protocol tools called through the Messages API's beta MCP connector should expect an array, not a plain string. The items are text blocks like `{"type": "text", "text": "Hello"}`. If the app gets images from MCP tools by sending `mcp-client-2026-11-21`, `image` blocks can be among them, though the API leaves some images out. A flag next to the array, `is_error`, reads `false` for a successful call. Both the flag and the `content` array belong to the `mcp_tool_result` block.